Loans and newsflashes account for five tool names in one Claude connector from Morningstar. On the newsflash side there are `newsflash_search` and `get_newsflash_for_loan`, written in lowercase with underscores. On the loan side there are `LoanModeUi`, `LoanDetails` and `LoanSearch`, written with capitalized words. The connector that lists all five is Morningstar Credit Analytics, described as offering "structured credit insights and analytics."